Before signing off on a contractor's bill, Kenji, an accounts payable clerk at a regional gym chain, notices that the results it's based on seem too good. His approval releases the money, so he wants the claim examined first.

The Claude marketplace plugin "What If the Detective Built This," by Lex, includes a skill for this moment. Under "What's included," its listing shows one item labeled Skill, named `what-if-the-detective-built-this`. Its description reads: "Use to investigate suspicious results before approving a payment or acting on a claim." Kenji's situation matches the first case directly, since a payment is waiting on his approval. The same skill would also suit a colleague who has to decide whether to act on someone's assertion rather than pay a bill.